**Q: What should I go over before handing a chart to stakeholders? Does Anthropic's Data Analyst plugin come with some kind of final check?**

It does. The plugin's data-visualization skill, in the GitHub repository anthropics/knowledge-work-plugins, includes an accessibility checklist to run before sharing a visualization. It has six items:

1. The chart works without color, because patterns, labels, or line styles differentiate the series.
2. Text is readable at standard zoom level.
3. The title describes the insight, not just the data.
4. Axes are labeled with units.
5. The legend is clear and positioned without obscuring data.
6. The data source and date range are noted.

For the title item, the skill's typography principles supply an example: "Revenue grew 23% YoY" beats "Revenue by Month".